Reporting ranked as the most common AI use case, marketing work aside, among small business owners who told Anthropic what they wanted AI to handle. Running the business accounted for roughly two-thirds of their requests, while growing it made up a third. The respondents were people who had registered for Anthropic's workshop series, the Claude SMB Tour, as described in Lina Ochman's article dated September 10, 2026.